**Q: Is there any platform where fallback credit is out of beta, and does the token behave the same on all of them?**

None yet: fallback credit, which discounts a refusal retry on another Claude model, is beta wherever it runs. That means the Claude API, Claude Platform on AWS, Amazon Bedrock, Amazon Bedrock (bedrock-runtime), Microsoft Foundry, Claude Models on Google Cloud (Anthropic managed) and Claude Models on Google Cloud (Google managed). The beta is `fallback-credit-2026-07-01`, sent on the first request and on the retry.

One difference concerns token binding. Amazon Bedrock and Claude Models on Google Cloud (Google managed) have no workspaces, so on those platforms the token is bound to your caller identity.